`model_map` sits in the `inference.gateway` block of a self-hosted Claude Managed Agents server's settings file. Its keys are the model IDs that agents can name, and its values are the IDs that your model gateway expects. Put every value in quotes. A model left out of the map is refused by the server. This example is for a gateway in `bedrock-invoke` format:

```yaml
inference:
  gateway:
    model_map:
      claude-opus-5-6: "us.anthropic.claude-opus-5-6"
      claude-sonnet-5: "us.anthropic.claude-sonnet-5"
```